**Matching file events in Claude to compliance activity types**

Text extraction from a user-added file carrying a Microsoft Purview sensitivity label is logged in the Compliance API's activity feed (`GET /v1/compliance/activities`) as `claude_file_text_extracted`. When Claude downloads all or part of a file from a connector, the type is `claude_file_imported`. In Claude.ai, a user viewing a file produces `claude_file_viewed`, and a user being denied access produces `claude_file_access_failed`. Uploads are filed as `claude_file_uploaded` and deletions as `claude_file_deleted`.